Intuit QuickBooks in Claude, a plugin for users in the United States on web and desktop, answers questions about a business's money. It can show which customers owe money and draft a reminder email, check whether there is enough cash for payroll and bills, and provide profit and loss or cash flow so the user can ask about anything that looks off. Good starting prompts are "Catch me up on my books for November," "Can I cover payroll this month?" and "Which customers owe me money?"